**What a Zoom Layers app declares at setup**

To draw and clear content on a Layers canvas, a Zoom app declares three pairs of capabilities: `drawParticipant` and `clearParticipant`, `drawImage` and `clearImage`, `drawWebView` and `clearWebView`. Context handling needs `getRunningContext`, `runRenderingContext` and `closeRenderingContext`. The rest of the required list is `postMessage`, `onMessage`, `sendAppInvitationToAllParticipants`, `onMyMediaChange` and `onRenderedAppOpened`. According to the Zoom plugin's Layers API reference in anthropics/knowledge-work-plugins, all fourteen names go into the `capabilities` array of the Zoom Apps SDK's configuration call, whose shape is shown here with the array abbreviated:

```javascript
zoomSdk.config({ capabilities: [...], version: '0.16' })
```